`kmsKeyArn`, `s3BucketArn` and `s3BucketOwner` make up the `--storage-configuration` value of `aws bedrock put-project-data-retention-storage`, which saves Enterprise Frontier Safeguards (EFS) storage on an end customer's Amazon Bedrock project. `kmsKeyArn` takes the ARN of the KMS key. `s3BucketArn` takes the ARN of the bucket. `s3BucketOwner` takes an AWS account ID, specifically that of the account owning the bucket. The three are written as one comma-separated string:

```bash
--storage-configuration "kmsKeyArn=arn:aws:kms:us-east-1:111122223333:key/1234abcd-12ab-34cd-56ef-1234567890ab,s3BucketArn=arn:aws:s3:::amzn-s3-demo-bucket,s3BucketOwner=111122223333"
```